**I only care about the first two pages of message batches. How would I stop there with Anthropic's Ruby gem?**

Drive the pages yourself. A list page in the Anthropic Ruby SDK has three members for this: `data` holds the items on that page, `next_page?` reports whether another page exists, and `next_page` returns it.

```ruby
anthropic = Anthropic::Client.new
page = anthropic.messages.batches.list(limit: 20)
page.data&.each { |batch| puts(batch.id) }

if page.next_page?
  page = page.next_page
  page.data&.each { |batch| puts(batch.id) }
end
```

A single item is available by index, as in `batch = page.data[0]`. These methods suit cases that need granular control over pages. When you simply want every item, `auto_paging_each` fetches more pages for you.